`/cma-onprem/` rules on a proxy or firewall need a matching set for `/cma-server/` when self-hosted Claude Managed Agents moves up from 0.16.0 or earlier. The new release calls the `/cma-server/` paths, so its requests can fail if only the original rules exist. Copy the rules rather than renaming them: old sandboxes and the console on your server continue to rely on `/cma-onprem/`, so those entries must remain in place.